**Where to find a list of Zoom Docs endpoints**

A developer who needs to see which endpoints the Zoom Docs API offers can go to Zoom's official OpenAPI JSON on the Zoom API Hub:

```
https://developers.zoom.us/api-hub/zoom-docs/methods/endpoints.json
```

An inventory mirroring that document is also kept in Anthropic's knowledge-work-plugins repository on GitHub. It belongs to the Zoom plugin for Claude, found under `partner-built/zoom-plugin`, where the rest-api skill holds it among its references under the file name `zoom-docs.md`.